Before the summarization evaluations in Anthropic's claude-cookbooks repository can be run, the machine must have two things installed: node.js and npm. They are prerequisites for Promptfoo, the tool behind the suite in `capabilities/summarization/evaluation`. With them in place, a user may either install Promptfoo through npm or call it directly through npx. The instructions in the guide's evaluation README all use npx.